The distinction between an artifact gap and a structural failure, two root-cause buckets in `/claude-api hillclimb` for Claude-powered apps, rests on one check: does the tuned artifact (the part of the app edited each round) contain the fact the model needed? In an artifact gap it does not, and the eval transcript shows the model guessing or searching, so another content round is the right fix. In a structural failure it does, but the model never got to it. Writing more of that unreached material will not help, and reorganizing the artifact will.